**Q: Claude Code caches our org's server-managed settings on disk. What if a developer edits that file, or just deletes it?**

The two cases play out differently. Server-managed settings are the policy that Claude Code fetches from Anthropic's servers for Team and Enterprise organizations, and the client keeps a cached copy.

If the developer edits the cached file, the tampered version can take effect at startup. The exception is the set of values that Claude Code withholds until the server confirms the payload; those don't apply from the edited file.

If the developer deletes the cached file, Claude Code behaves as it does on a first launch.

Both actions are possible because server-managed settings are a client-side control, not a security boundary.